**Q: Isn't it kinder to wait a couple of weeks before rejecting someone, so it doesn't feel like a snap decision?**

Not according to the hiring-screener skill in Anthropic's Small Business plugin. Its rule for declines, the messages that turn a job candidate down, is "Fast beats gentle." The skill holds that two weeks of silence costs the owner far more goodwill than a clear no on day three.

The timing it gives is to send declines as soon as the decision is real. An owner who has settled on a no three days after someone applies would, under this guidance, tell that person then instead of holding the message back for the sake of appearances.